Allocating and optimizing ad budgets dynamically, validating data in real time and checking process integrity are among the jobs one digital marketing company hands to Claude's reasoning. The same company also uses it to automate workflows end to end across advertising platforms, to generate and deploy content on multiple platforms, and to make complex campaign management decisions. Anthropic's customer story identifies this company as Advolve, a B2B Service-as-a-Software business.